Files written by an agent keep turning up in a developer's home folder on the Linux server behind a genealogy site. He had launched the listening process from wherever his shell happened to be.

The process is the `ant` CLI worker for a Claude Managed Agents self-hosted environment (beta), and without the `--workdir` flag it uses the current directory. The fix is to create a working directory first and pass it in. On Linux, choose `/workspace`, the location where Anthropic's cloud sandboxes keep skills and repositories:

```bash
sudo mkdir -p /workspace && sudo chown "$USER" /workspace
ant beta:worker poll --workdir /workspace
```

On the Claude API, the command reads `ANTHROPIC_ENVIRONMENT_KEY` (the Console-generated key for the queue) and `ANTHROPIC_ENVIRONMENT_ID`, so both must be exported on that host beforehand. The worker is always-on: it polls for sessions until he stops it.